A graduate student wants to convert interview transcripts into vectors so she can cluster them by topic, and she has nothing set up yet. What does she need before writing any code?

The Claude Cookbooks embeddings guide lists the steps for accessing embeddings from Voyage AI, Anthropic's preferred provider for text embeddings. She first signs up on Voyage AI's website at dash.voyageai.com, then obtains an API key, and then sets the key as an environment variable for convenience:

```bash
export VOYAGE_API_KEY="<your secret key>"
```

With the key in place, she has two ways to obtain embeddings: the official `voyageai` Python package, or HTTP requests. The variable helps in both cases. The Python client picks up `VOYAGE_API_KEY` automatically, and the guide's `curl` example refers to it as `$VOYAGE_API_KEY` in the request header.